**Traditional tool calling baseline in the Claude Cookbook PTC tutorial**

The baseline agent in the Claude Cookbook tutorial on Programmatic Tool Calling (PTC), published November 24, 2025, used traditional tool calling, in which every tool invocation goes through the model. Running `claude-sonnet-4-6` against a mock team expense API, it identified the three engineers who exceeded their $5,000 quarterly travel budget: Alice Chen, Carol White and Grace Taylor. The task succeeded, but the run was expensive, with 4 API calls, 110,473 total tokens and 35.38 seconds. These numbers were the reference point for trying PTC, in which Claude writes code that calls the tools.